Before leaving on a six-week trip, the only developer at a small board game publisher kicks off a bulk job that has Claude rewrite several thousand card texts. Her plan is to download the output when she returns.

That plan would miss the window. With the Message Batches API on Claude Platform, which processes Messages API requests asynchronously at half the standard price, results are available for 29 days after the batch is created. The count starts at creation, not at the moment processing ends, and six weeks is 42 days. Since a batch takes at most 24 hours, a better approach is a script that waits for it to end and then copies every result into the publisher's own database. In the Go SDK, that script reads the output through this call:

```go
stream := client.Messages.Batches.ResultsStreaming(ctx, batch.ID, anthropic.MessageBatchResultsParams{})
```